**Worst case if I gamble on a redeploy and the older self-hosted Claude Managed Agents release doesn't like the migrated schema?**

If the old release refuses the migrated database, it leaves that database unchanged, so you can still fall back to restoring your backup. For that reason, trying a redeploy first is the recommended move when you can't tell whether the old release will accept the database.

The bigger risk depends on the version you return to. When you redeploy 0.16.x or earlier, sessions that the new release served can fail or end after the rollback, and they can lose their `/workspace` files. Weigh that before you redeploy one of those releases.